Reviewing open comment periods on an NPRM (notice of proposed rulemaking), logging decisions and tracking deadlines is the job of `/regulatory-legal:comments` in Anthropic's regulatory-legal plugin, part of claude-for-legal. Seeing which flagged gaps remain unclosed is handled separately, by `/regulatory-legal:gaps`. The two skills rest on one shared framework for tracking gaps and comments, which each of them loads from a reference skill named gap-surfacer.